Revocation and unlinking are separate operations for a linked cloud account in Anthropic's Verification Portal. Revocation means removing the verification access that you granted Anthropic in your cloud during setup, and you can do it yourself whenever you want. The account remains linked afterward, although an AWS account or a Google Cloud project can't be refreshed until you grant the access again. Unlinking ends the link itself, and you can't do it on your own: you request it from your Anthropic account team or Anthropic support.